`suppress_notification` is an optional boolean in the request body of Deny Spend Limit Increase Request, an endpoint in the Claude API's beta organization API. It controls the email that follows a denial: Anthropic emails the person who made the spend limit increase request unless this parameter is set. The endpoint accepts no other body parameter, so a body either carries this one field or is empty.

```json
{"suppress_notification": true}
```